**Q: How exactly do I configure MCP Tunnels so OAuth backend calls use the tunnel while the authorize page stays on our allowlisted host?**

This split-endpoint setup in MCP Tunnels (private beta) takes three steps. First, add an MCP Gateway route for the auth server:

```yaml
routes:
  mcp: http://your-mcp-server:8080
  auth: http://your-auth-server:8080
```

Second, have the auth server's `/.well-known/oauth-authorization-server` return the following, where only `authorization_endpoint` uses your existing hostname:

```json
{
  "issuer": "https://auth.<tunnel-id>.tunnel.anthropic.com",
  "authorization_endpoint": "https://<your-allowlisted-host>/authorize",
  "token_endpoint": "https://auth.<tunnel-id>.tunnel.anthropic.com/token",
  "registration_endpoint": "https://auth.<tunnel-id>.tunnel.anthropic.com/register",
  "code_challenge_methods_supported": ["S256"]
}
```

Third, point the MCP server's `/.well-known/oauth-protected-resource` at the tunnel issuer:

```json
{
  "resource": "https://mcp.<tunnel-id>.tunnel.anthropic.com",
  "authorization_servers": [
    "https://auth.<tunnel-id>.tunnel.anthropic.com"
  ]
}
```